The lead developer of an interactive fiction app has been told to prototype a dungeon-master agent on `claude-fable-5-1`. He assumes that the point-and-click route covers only Opus, Sonnet and Haiku, and he prepares to write the whole setup by hand.

The visual agent builder in the Claude Console, which creates Claude Managed Agents agents, supports that model along with six others from the Fable and Mythos lines:

- Fable: `claude-fable-5-2`, `claude-fable-5-1`, `claude-fable-5`
- Mythos: `claude-mythos-5-2`, `claude-mythos-5-1`, `claude-mythos-5`, `claude-mythos-preview`

He chooses `claude-fable-5-1` under Model and system prompt, writes the dungeon master's instructions in the full-width editor, and tries a scene in the inline session runner. The builder is in beta on every model, these seven included. Managed Agents is in beta on the Claude API and Claude Platform on AWS.